A tampered base image, an unconfined tool process, old tool output sitting on disk and a leaked environment key have something in common: when tools run in a container you operate, Anthropic cannot address them for you. Verifying the image and supply chain, sandboxing execution within the container, enforcing retention after output arrives on your side and fast-revoking the key all lie beyond what Anthropic can do. These limits apply to self-hosted sandboxes in Claude Managed Agents, the environments created with `config.type: "self_hosted"`.